To show how a complete bid and an incomplete one differ on record, Anthropic's claude-for-manufacturing plugin walks through a fictional black oxide sourcing event triggered by a quote. One supplier answers in the mandated format, so nothing is listed as missing:

```yaml
conformance: conforming
fields_missing: []
```

The other answers off-format, which leaves its unit prices null, fills its `fields_missing` list and sets `restatement_requested: true`. The buyer's selection record comes last, awarding the conforming bid and showing `po_raised: false`. These three YAML records, all with invented companies and sample data, form the worked example of the plugin's supplier-bid contract.